The same string, `https://api.anthropic.com`, shows up on both sides of an example SPIRE federation with the Claude API. On the workload side, spiffe-helper requests JWT-SVID identity tokens for it, which places it in the `aud` claim:

```text
jwt_svids = [{
    jwt_audience       = "https://api.anthropic.com"
    jwt_svid_file_name = "token"
}]
```

On Anthropic's side, the federation rule compares that claim with a value of its own, so the two should agree. The rule holds its value in the `audience` field of the `match` block.